While tidying an old rollback script, Arjun finds a header with a date in it and wonders whether deleting it will break the call that switches his company's Plugin to another build.

The header is `anthropic-beta: ce-plugins-2026-09-01`. The Update Plugin endpoint of the Claude Plugins API, `POST /v1/organizations/plugins/{plugin_id}`, accepts it but does not require it. There is one condition for dropping it: a request without that header must send `anthropic-version`. Arjun can keep the beta header, or remove it and make sure the script has a line like this:

```bash
-H 'anthropic-version: 2026-10-21'
```

He should be careful when testing, because a successful call pins the Plugin's served version (the one members receive), and pinning cannot currently be undone. The Plugins API is available only to Claude Enterprise organizations without HIPAA readiness enabled.